Larisa Cavallaro, AI Automation Engineer at Zapier, told Anthropic in a customer Q&A that Claude Cowork opened doors she didn't expect beyond analysis. Through it she learned how to work with new file types, push code to GitLab and host projects on Vercel. She also said she came to understand security standards at a level she didn't have after four years working in security.